The first report from a market-research founder's agent comes back mediocre. His instinct is to rewrite the prompt, swap a tool and tighten the scoring criteria all in one go.

The grade-and-iterate step of launch-your-agent, Anthropic's Claude Code skill for Claude Managed Agents, allows one change per round. Claude reads the grader's verdict and the outputs against two references: the rubric that defines "done", and the known-good answer for eval case 1, the test example used for the first run. The comparison is laid out as a grading table. The next move is picked via AskUserQuestion, then Claude changes ONE thing and kicks off again.

The kind of change matters. A rubric edit is free. A change to the system prompt or the tools creates a new agent version, v2. He picks one of his three fixes, reruns, and reads the next verdict.